Server-Sent Events (SSE) are how the Anthropic TypeScript SDK delivers a streaming response from the Claude API. A developer who wants to inspect each event, for instance by printing its type, iterates over the stream with `for await`. The request is an ordinary `client.messages.create()` call with one added parameter, `stream: true`:

```typescript
const client = new Anthropic();

const stream = await client.messages.create({
  model: "claude-opus-5-6",
  max_tokens: 1024,
  messages: [{ role: "user", content: "Write a short poem." }],
  stream: true
});

for await (const messageStreamEvent of stream) {
  console.log(messageStreamEvent.type);
}
```